A technical writer evaluating a model that drafts long migration guides keeps finding answers that end mid-paragraph and are graded as wrong. He assumes the model gave up.

The audit checklist of the eval-audit-and-sweep skill, from Anthropic's "Picking the Right Model" workshop, offers another explanation. It tells Claude to find the longest prompt and the longest plausible correct answer in the task set, then compare them against the configured context window and the output-token cap, the limit on how much the model may write. A model that runs out of output budget mid-answer is marked wrong for a harness-config reason, not a capability one, and the truncation is easy to misread as the model choosing to stop.

The checklist adds that this is especially common in agentic evals, where the trajectory grows over many turns.